"The OS identity broker is unavailable" is an error that Claude Desktop on 3P can show during a brokered Microsoft Entra ID sign-in. A brokered sign-in runs through the operating system's built-in Microsoft sign-in component rather than a browser or device code. The error means that the device does not meet the device preparation requirements for that broker. The component is Web Account Manager (WAM) on Windows, and on macOS it comes from the Intune Company Portal app together with the Microsoft Enterprise SSO plug-in. Troubleshooting this error starts with checking how the device itself is set up.